Kenji wants a two-word label, the name of the environment he's working against, always in the corner of his eye in Claude Code. A whole panel is too much for it.

A mod, a Claude Code plugin with JavaScript hooks, can draw at the `BesidePrompt` render site, which keeps a short status in view beside the prompt, at the bottom right of the terminal. It requires Claude Code v2.1.331 or later. In the terminal it also requires fullscreen rendering, so Kenji runs `/tui fullscreen` at the Claude Code prompt.

Space is limited: the status must fit within `e.props.maxColumns` columns. His `ui.render` hook checks the length first and passes the event on when the label is too wide:

```javascript
on('ui.render', { component: 'BesidePrompt' }, async ($, e, next) => {
  const { Text } = $.ui.resolve(e)
  const status = 'env staging'
  if (status.length > e.props.maxColumns) return next(e)
  return Text({ children: [status] })
})
```